At a three-shift bottling plant, a scheduler notices that Tuesday looks poor and Wednesday looks unusually strong, and suspects the night crew's output landed on the wrong date. One of the plant's shifts starts on one calendar day and ends on the next. The Claude for Manufacturing daily-production-report skill handles such shifts with a `production_day` attribution rule that is configured per site: output goes either to the day the shift started or to the day it ended. The report states which convention is in use, so the scheduler can check it against the plant's practice. The skill warns that getting the rule wrong moves a whole shift of output to the wrong day, making one day look bad and the next look good.